**Who does what: the ap-processor skill and the business owner**

The ap-processor skill in Anthropic's Small Business plugin divides vendor payments between what Claude prepares and what the owner decides or carries out.

| Stage | Claude, as the skill instructs | The owner |
|---|---|---|
| Coding gate | Asks to stage coded bills as unpaid bills, for example in QuickBooks | Approves the bookkeeping |
| Payment gate | Asks a separate question about paying specific bills out of an account on a given day | Approves money leaving |
| Payment methods | Groups the run by ACH, check, card, or vendor portal, according to how each vendor gets paid | Executes the payment in their bank or ledger |
| Short pay (paying part of a bill) | Records the amounts paid and held, reads `../../../shared/voice-profile.md`, drafts a vendor note with the invoice number and the specific line, and holds it for approval | Decides to pay only part of the bill |

Two lines in this division are fixed. The first is that the two gates are never combined, because a yes to bookkeeping is not a yes to money going out. Should the owner say to just handle it, Claude is still to ask both questions and to explain, one time, why the second remains. The skill's Payment Run reference ranks collapsing the gates as "the single worst thing this skill could do."

The second is stated as "No payment is ever initiated here." A connector might technically permit it, but the owner presses the button. The reference judges that boundary to be worth more than the two minutes that skipping it would save.